An audiobook publisher's software vendor writes chapter blurbs for the whole backlist in one bulk submission and intends to pay for that run itself. Two engineers disagree: one wants each request to state explicitly that the vendor pays, and the other wants to say nothing about payment.

Both approaches work. The vendor uses Linked billing, a beta Claude Platform OAuth feature that lets an app choose per Claude API request whether it or a linked customer pays. Setting `bill_to` to `self` marks a request as the app organization's own expense. In a message batch, omitting `billing_policy` gives the same outcome: the vendor is billed as usual. Only requests that send `billing_policy` need the beta header `user-profiles-billing-2026-10-01`. Neither option is open to an organization that Anthropic has limited to billing customers, because it can't use Message Batches.